Ravi keeps his editor settings in one folder and links to them from each project, so `settings.json` in his current project is only a pointer to the real file. He asks Claude Code to write new contents to that path, and it declines with a message of this form:

```text
Refusing to write <path>: it is a symbolic link. Write to the link's target path instead
```

A symbolic link is a file entry that points to another file, and the file it points to is the link's target. Claude Code refuses to write to a path that is a symbolic link. The fix is the one that the message names: write to the target path. Ravi looks up where `settings.json` points and asks Claude to write the change to that location.